**I inherited a Claude Opus 4.1 app with several tools. Our handlers parse whatever input Claude passes them, and they've been stable for ages. Safe to leave them alone when we adopt Claude Opus 5.6?**

Review them first. For Messages API code that starts on Claude Opus 4.1 or Claude Opus 4.5, checking how you read tool input is a migration step for Claude Opus 5.6. Find the places where your handlers read the input of a tool call, and try them against Claude Opus 5.6 in a development environment before production traffic switches. Only those two starting models have this step. It isn't listed for Claude Opus 4.6 or later Opus models, or for Claude Sonnet 5 or later.